Serving Agent Skills over the Model Context Protocol adds little new protocol surface: three methods, with no further methods, message types or schema changes. Everything else, such as reading a skill's files through `resources/read`, uses what MCP already has. The three additions are `resources/directory/read` for listing a directory's children, `skills/get` for a single entry and `skills/list` for enumeration. They were introduced by the Skills Extension, SEP-2640, which was created on 2026-04-23.